Two different failures land in the same branch of a security monitoring tool, since both arrive with an identical HTTP status and error type. The developer wants to give each its own remedy.

With the Compliance API on Claude Platform, status code plus `error.type` is normally the right thing to match. A few responses share both values, and for those there is a tiebreaker. When the body includes `error.details.error_code`, that code identifies the case. When it does not, the message is what distinguishes the responses.

```python
def tiebreaker(body):
    error = body["error"]
    code = error.get("details", {}).get("error_code")
    return code if code else error["message"]
```

The Python helper prefers the code and falls back to the text. For example, among 400 `invalid_request_error` responses, one carries the code `api_key_not_restricted_to_organization`, while another is recognized by the message `Compliance API is not enabled for this organization`.